A platform engineer at a software company has two requests for the Claude Office add-in. One is to give every employee a different credential for the company's LLM gateway. The other is to connect the design team to Linear and the support team to Jira. She wants the least work for each.

Anthropic's claude-for-msft-365-install bootstrap guide advises picking by what is being carried. Extension attrs, which are flat per-user strings, are good for token rotation and region overrides. If only `gateway_token` changes per user, attrs are less work.

A bootstrap endpoint, an HTTPS service she hosts that returns per-user JSON, is needed for `mcp_servers`, `skills` or anything structured. A Linear MCP server for one team and a Jira one for another is the guide's own example of that case. Her first request alone would need only attrs, but her second requires the endpoint.